**Carrying a maintenance flag through an upgrade**

During its nightly stock count, a bicycle shop's assistant keeps its inventory server listed in requests but turns that server's tools off with a single true-or-false value. The developer is modernizing the request builder and needs a new home for the value.

The assistant relies on the MCP connector, Claude's beta route from the Messages API to remote Model Context Protocol servers. Under the deprecated `mcp-client-2025-04-04` header, the boolean was `tool_configuration.enabled` inside the server entry. Its replacement is `default_config.enabled` in an MCPToolset, the object in `tools` that configures a server's tools. The old `tool_configuration.enabled: false` turns into this:

```json
{
  "type": "mcp_toolset",
  "mcp_server_name": "example-mcp",
  "default_config": {"enabled": false}
}
```

The developer deletes `tool_configuration` from the `mcp_servers` entry, confirms that `mcp_server_name` equals the server's `name`, and changes the beta header to `mcp-client-2025-11-20`.